`betas=["context-management-2025-06-27"]` is the argument that enables context editing, a beta feature of the Claude API, in the Anthropic Python SDK. The value is a list that holds the feature's beta header. Pass it to the `create` method under the client's `beta` property, next to the usual `model`, `max_tokens` and `messages` arguments.

```python
from anthropic import Anthropic

client = Anthropic()

response = client.beta.messages.create(
    model="claude-opus-5-6",
    max_tokens=1024,
    messages=[{"role": "user", "content": "Hello, Claude"}],
    betas=["context-management-2025-06-27"],
)
```